Inspecting the sandbox of a car-rental agent running on Amazon Bedrock, a developer looks for the folder of saved branch notes that a friend described from a Claude API project. No such folder is mounted.

This is expected. Memory stores, the beta Claude Managed Agents feature that carries text documents between sessions, work differently on Amazon Bedrock. There the agent reaches a store through memory tools that the service runs, not through a directory mounted in the sandbox as on the Claude API's cloud sandboxes. The beta header differs as well: memory store requests on Amazon Bedrock use `managed-agents-2026-04-01`, and `agent-memory-2026-07-22` should not be sent. To set up memory stores on Bedrock, the developer follows AWS's documentation rather than copying the friend's Claude API setup.